When one more document lands after a Claude-built knowledge graph already exists, the names extracted from it should be matched to the canonical entities the graph holds, not compared among themselves. Only edges that the graph lacks get added. Existing entity profiles stay as they are unless the documents behind an entity have changed in a material way, which is the trigger for re-summarizing. The Claude Cookbook guide "Knowledge graph construction with Claude" files this procedure under incremental updates.